**Questions and answers on page 1 and the format of an initiation report**

These answers concern report-template.md, the report template of the initiating-coverage skill, found in the equity-research plugin of Anthropic's anthropics/financial-services GitHub repository.

**Which page matters most?**
Page 1. The template's usage notes call it the most important page of the report.

**What has to fit on it?**
All key information: fast facts, a financial snapshot, three charts, a valuation summary, the investment thesis and the risks.

**Should it be written first, since it comes first?**
No. The notes say to write the page-1 executive summary last, once the full analysis has been completed.

**How full should the pages be?**
The template sets a target of 60-80% page coverage with minimal white space, on the view that professional equity research is extremely information-dense.

**How many elements go on a page?**
Between two and four distinct ones, counting tables, charts and text blocks. Charts are embedded inline in the text paragraphs.

**Is the template itself the deliverable?**
It is not. The template is an outline, and it is meant to be converted into a professional Word document using the DOC skill, also called the DOCX skill. It states that markdown content must not be generated in place of the .docx file.

**What does the Word document need?**
Proper formatting and styles, headers and footers, and page numbers. Headers, body text, tables and charts should each use consistent styles from start to finish, with one color scheme chosen and kept.